To learn why an example Claude Code `settings.json` in anthropics/claude-code-playground is configured the way it is, a reader opens the README that accompanies it, since that document explains the choices. These READMEs share a common basis, the file `_template/README.md` in the same GitHub repository. Each example and its README are kept in a folder of their own, and those folders make up the `claude-code/settings/` directory.